A front-end lead at a logistics company is reviewing a redesign and has a list of worries. The colours feel unrelated to freight, some interaction states were never designed, and a proposed scrolling animation might slow the pages or hurt search ranking. He wants to know whether one tool claims to cover all of these.

The Human Design plugin in the Claude plugin marketplace addresses each point in its listing. According to that listing, it provides a design identity per project, colour that fits the business domain, every interaction state and real photographs. On the animation question, the listing promises "scroll motion that costs no speed or SEO." It also names Chrome renders that measure the result. These are the listing's own claims, found at claude.com/marketplace/plugins/human-design, where an "Add to Claude" link adds the plugin.